**Strip-and-retry after a preserved-thinking 400**

Strip-and-retry means removing refused thinking blocks and resending a Claude API request after the preserved-thinking check returns a 400. That check matches replayed thinking to its original conversation on models such as Claude Fable 5.2 and Claude Mythos 5.1. Strip from the rejected block onward, which forms a trailing run. If the history holds `role: "system"` messages or two same-role messages in a row, strip every thinking block instead. Persist that the strip happened, so later requests send the same stripped history and not the refused blocks.